**Decision guide: which Claude Code on desktop feature fits the situation**

Anthropic's February 20, 2026 update to Claude Code on desktop added several tools. This guide matches four situations to the one that applies.

**You began in the terminal and now want the desktop app.** Run this command in the Claude Code CLI (command-line interface) session:

```
/desktop
```

The full context of the session comes with you into the desktop app.

**Something in the running app looks wrong.** Use the app preview, which shows your running app inside the desktop interface. There you can select the visual element in question and send feedback straight to Claude so that it can iterate.

**The changes look right, but nothing has been pushed.** Choose the "Review code" button. Claude goes through the local diffs and writes comments in the desktop diff view, pointing out bugs, offering suggestions and spotting potential issues inline. The check happens before any code leaves your machine and is meant to catch obvious issues. You can then ask Claude to address those comments and change the code.

**A pull request (PR) is open on GitHub and another task is waiting.** Move on to the new task. Claude Code monitors the original PR in the background and attempts to fix failures in CI (continuous integration) checks, which is the job of the auto-fix setting that you enable. The intent is for the PR to be ready to merge when you switch back, or already merged automatically if auto-merge is enabled and all checks have passed.